Restrictions for Covered Models, a designated group of Claude models, are easy to attach to the wrong program. They qualify the zero data retention status of direct model prompting, and they do not appear in the HIPAA status, which reads "Eligible" alone. A developer comparing the two programs finds eligibility under each, with the model-related caveat on zero data retention only. These statuses belong to the Messages API and apply to its endpoint, `/v1/messages`.